Legacy Zero Data Retention (ZDR) changes where a company uses Enterprise Frontier Safeguards (EFS) on Claude Platform if the company also has a Business Associate Agreement (BAA) with Anthropic. With both in place, EFS should be used in a new organization. The company must also not confirm that its current organization is free of protected health information (PHI). That warning covers both routes for confirming: the Verification Portal and the Anthropic account team.